Ahmed just merged two agents in a car rental support system. His director wants numbers showing whether things improved, plus a note explaining the change.

Anthropic's single-agent-loop-kit measures a merge in three opening moves. First, run the eval as the next variant. Second, write `change.md` in the variant directory. Its first line says what changed, in one sentence, and the rest says why, which gives Ahmed's director her note. Third, compare against the last variant that was kept:

```bash
python3 <skill folder>/scripts/compare.py .claude/hillclimb/<flow> <last kept variant> <this variant>
```

The reference point is the last kept variant, which is not necessarily the most recent run. The comparison table from this script is part of what gets reported at the check-in, where the person decides whether to keep, fix or revert the merge.